# Loud failures and quiet ones in Managed Agents configuration

Configuration mistakes in Claude Managed Agents (beta) surface in different places. Some stop an API request, some reach only the agent, and some produce empty output. Two lists recur below: `allowed_hosts` on a `limited` environment and `allowed_domains` on the `web_search` or `web_fetch` tool.

| Situation | Where it shows | What happens |
| --- | --- | --- |
| An enabled web tool's `allowed_domains` entry is outside `allowed_hosts`, and you create a session or add the entry in a session update | Your API call | 400 error |
| The same mismatch, in a session that a deployment starts on schedule or by manual run | Tool output | Session is created; nothing returns from hosts outside `allowed_hosts` |
| Tool lists `example.com`; `allowed_hosts` has only `*.example.com` | Tool output | Creation check passes; nothing returns from `example.com` itself |
| An administrator turned the tool off on the Claude Console's Capabilities page | The agent | Each call gets an error result; the session continues |
| Header-only injection, but the service expects its key in the body | The third-party service | It receives the placeholder and rejects the request |

For the wildcard case, list `example.com` alongside `*.example.com` when the agent needs the site and all of its subdomains. Otherwise name exact hosts.

The Capabilities page can also restrict domains for the organization. A search result or fetched URL must then pass both those restrictions and the tool's own lists, so an entry in `allowed_domains` may not be enough.

The last row concerns environment variable credentials in a vault, where sandbox code holds a placeholder in place of the secret. The recommended `injection_location` is `{"header": true, "body": false}`, paired with `limited` credential `networking` that names the exact hosts the key is for. Verify that the service reads the key from a header before applying it.